**Programmatic tool calling on a 75-tool benchmark**

Programmatic tool calling is the Claude API feature that lets Claude invoke tools from code in a code execution container (tool version `code_execution_20260120` or later) without a model round trip for each call. Anthropic tested it internally on a project-management agent benchmark with 75 tools, using a production Claude model whose version was not specified. Enabling the feature cut billed input tokens by roughly 38 percent. Task accuracy did not change. Savings on other workloads vary with their shape.